With `eager_input_streaming: true`, which streams tool input as Claude generates it, the Claude TypeScript SDK parses each tool input when its content block closes. The beta tool runner (`client.beta.messages.toolRunner`) then validates the parsed input against the Zod schema given to `betaZodTool` and never calls `run()` on input that fails. JSON that cannot be parsed at all has a different outcome: the iteration rejects, so the `for await` loop over the runner throws.

```typescript
try {
  for await (const messageStream of runner) {
    await messageStream.finalMessage();
  }
} catch (err) {
  // unparseable tool-input JSON lands here
}
```